**The "Allow" step for custom Claude for Android widgets**

"Allow" is the permission a custom Claude for Android widget waits for when it uses a connected app (a connector), Claude, or an outside website. The user taps it in the Claude app, and from then on the widget can use those services even while the app is closed. Each widget can use one connected app, while a scheduled task can combine content from more. Custom home screen widgets are in beta on the Pro, Max, and Ultra plans.